**Q: How does the Anthropic Terraform provider's agent data source break down where fetchable URLs come from?**

It splits them three ways. In the `anthropic_beta_agent` data source, which reads a Managed Agents agent, the object at `tools.agent_toolset_20260401.configs.web_fetch.url_sources` has three read-only attributes:

- `client_tool_results` covers the results of custom tools.
- `server_tool_results` covers the results of the web_search and web_fetch tools.
- `user_input` covers URLs in the text of user messages.

Each of the three is itself a nested object of type Attributes. Each is null when not set, and in every case null is the permissive reading: all custom tools' results, both web tools' results, or the URLs in user messages are allowed. The provider is in public beta, so breaking changes are possible.